"AI Capabilities and Limitations" is a course on Claude Academy. It runs to 13 lessons, beginning with "Intro to AI Capabilities and Limitations" and ending with "Next Steps". After the last lesson comes a quiz titled Course Quiz, and the course outline closes with a completion badge.